To get a first database search going, a law clinic student using Anthropic's legal-clinic plugin receives starting queries suited to the clinic's research tool, Westlaw or otherwise, and is expected to refine them based on the results. On CourtListener, the sample query for a habitability issue is `implied warranty of habitability AND (heat OR heater) AND [State]`, while the Westlaw version is `"warranty of habitability" /s heat! & [State]`. Such search terms are part of the roadmap produced by the `research-start` skill.